A research associate finds unlabeled cell count exports from two models of the same maker's counter and cannot tell which file came from which machine.

The instrument-data-to-allotrope skill in Anthropic's Bio-Research plugin attempts to identify the instrument type from file contents, and the two Vi-CELL models leave different column headers. It recognizes Vi-CELL BLU by the headers "Sample ID", "Viable cells (x10^6 cells/mL)" and "Viability (%)" in a CSV with a specific column order. It recognizes Vi-CELL XR by the headers "Sample", "Total cells/ml" and "Viable cells/ml", and multiple export formats are supported for that model. The associate can read the header row the same way: "Sample ID" beside "Viability (%)" points to BLU, and "Total cells/ml" points to XR. Detection is an attempt based on these patterns rather than a guarantee.